An engineering director at a logistics firm keeps a rule: tools that have finished their beta can go to every repository, while beta tools get a trial in one project first. He is sorting the automated GitHub pull request helpers available to his Enterprise organization into those two groups.

The helpers are the Claude Ship agents, offered on Team and Enterprise plans, and their release status differs. Code Review, which posts findings as inline comments ranked by severity, is generally available. PR Steward, which pushes commits that fix failing checks and merge conflicts, is in public beta. Claude Approvals, the check that reports who still has to approve, is also in public beta. Under his rule, Code Review is the only one that qualifies for broad use. The recommended setup starts small regardless: one agent at a time in one repository, beginning with Code Review.